"Is this the right tool for what I'm doing?" asks a network engineer who has to move a router configuration next month and present it to a review board first. He is looking at `/change-request`, a skill in Anthropic's Operations plugin (GitHub repository anthropics/knowledge-work-plugins).

The skill names four occasions for its use:

- proposing a system or process change that needs approval
- preparing a change record for CAB review, where CAB means change advisory board
- documenting risk and rollback steps before a deployment
- planning stakeholder communications for a rollout

His job matches the second and third: he needs a record for the board, and he needs risks and rollback steps written down before the deployment. He runs `/change-request` followed by a description of the router change.